An antiques-appraisal app sends a seller's description and several large photos with each request. After a trial on Claude Haiku 5.5, the usage dashboard shows bigger numbers for the very same listings, and the developer suspects duplicate uploads.

The increase is expected. Claude Haiku 5.5 has a different tokenizer from Claude Haiku 4.5, and identical text produces approximately 30 percent more tokens, with the exact rise depending on content. Large images also count as more visual tokens, which raises cost: a 2,000 by 1,500 pixel photo costs about 2.5 times as many visual tokens on Claude Haiku 5.5 as on Claude Haiku 4.5.

The developer should recount the prompts with token counting, setting `model` to `claude-haiku-5-5`, and discard the old counts. The `max_tokens` limits need another look, since one tuned for Claude Haiku 4.5 might cut off equivalent output. Cost estimates need recomputing with Claude Haiku 5.5's counts and prices.